**Is "held out" only a display rule?**

*I hid everything sensitive on my hillclimb results page, the one beyond `report.html` for a Claude API app. I assume the scores that remain visible are fair game when planning round four.*

Not for test cases. A hillclimb improves an app through rounds of proposed changes, and its test split is held out from that process. "Keep the held-out set held out" constrains your page in two ways. First, it narrows what the page may display. Second, it covers what the page does display: nothing shown about a test case may feed the next change. If the case table shows a test case dropping, that drop cannot become the reason for your next edit.